# Decision guide: where a fix belongs in anthropic-sdk-typescript

A code generator writes most of anthropics/anthropic-sdk-typescript from the OpenAPI spec. These questions, drawn from the repository's `CLAUDE.md`, decide where a change goes.

**Is the line generated?** Generator commits carry the trailer `Stainless-Generated-From: <sha>`, whose SHA is pure generator output; hand-written commits carry no such trailer. Compare against it:

```sh
git log -1 --grep='^Stainless-Generated-From: ' --format='%(trailers:key=Stainless-Generated-From,valueonly)'
git fetch origin <sha>
git diff <sha> -- <path>
```

Lines present only on your side are hand-written. For a line in the generated commit, keep going.

**Does a real response fail to fit the generated types?** A missing field, an unknown enum member or a nullability mismatch is a spec bug, so fix the spec.

**Is generated plumbing broken?** Trouble in request building, retries, SSE decoding or serialization is a generator bug, so fix the generator.

**Must a local patch land first?** State in the PR that the real fix is upstream.

**Are you changing lines or adding them?** Because new output is merged with hand edits, an edit outlives regeneration but may conflict with it. Changing generator-written lines, such as a method's parameters, is likely to conflict when the spec next changes. Additions of your own, such as a new method, are usually fine at any size. While resolving a conflict, leave out code the generator removed.

**Is the file one the generator writes?** It writes `REVIEW.md`, all of `CLAUDE.md` apart from "This repository's own rules", and workflows under `.github/workflows`. Avoid editing a workflow, since the change tends to conflict with the next codegen push. Files only the generator writes, including `.stats.yml` and `scripts/mock-spec.json.gz`, conflict too and should not be committed.